**Troubleshooting: the eval report has no cost column**

*Symptom.* You built an eval for a Claude API application with the `/claude-api build-eval` workflow. The report's full viewer shows no cost column, and neither does the status table of hillclimb, the step that iterates on the app to raise its eval score.

*Cause.* During grading design, the workflow asks which side-channel metrics matter for your product. These are per-case measurements logged in addition to output quality. Your answers are written to `perf_fields` in `_state.json`, and only the metrics listed there are shown in those two views. If cost was not among your picks, it is not displayed.

*Is the data lost?* No. `perf_fields` decides what you see, and it does not decide whether `model` and `usage` get saved. The eval runner records both of those regardless of the selection, so `cost_usd` can be introduced later even though nobody asked for it when the eval was first set up.

*Fix.* Add `cost_usd` to the displayed metrics in `perf_fields`.

*While you are there.* Review the rest of the menu, since other columns may be absent for the same reason. Besides cost, the runner is able to log these for each case:

- latency
- output length, counted in words or tokens
- tool-call count
- whether the model refused
- whether the output reached `max_tokens`
- format adherence, which applies when the output is structured

Any of these that was not picked will be missing from the report's columns and from hillclimb's status table.